`Anthropic` on NuGet and `com.anthropic:anthropic-java` are Anthropic's Claude API client SDKs for C# and Java. The C# package, at latest version `13.25.0`, supports .NET Standard 2.0+ and integrates with `IChatClient`. The Java package, at latest version `3.27.0`, uses a builder pattern and provides async through `CompletableFuture`. Each is a general-purpose Messages API client for its language.